# Design note: how the self-hosted Agent Proxy handles Anthropic API connections

## Context

For most HTTP and HTTPS requests from a Claude Code session, the self-hosted Agent Proxy sends Anthropic a check, a description of the request, before forwarding it. Connections to the Anthropic API skip some of those steps. An *Anthropic token* is a runner or session token that the Anthropic API accepts directly. By default, runners and sessions hold tokens that work only through an Agent Proxy.

## What the proxy doesn't change

Whatever Claude reads and writes in a session reaches Anthropic, for example in the session's transcript. That holds whether or not an Agent Proxy is in the path.

## The decrypting path

The proxy decrypts the API connection and can forward requests on it without a separate check. Model calls, claude.ai connector calls, and the session's transcript are all part of the decrypted traffic. On some API routes, model calls among them, the proxy redeems the token that the runner or session sends for the Anthropic token.

## The pass-through path

Some sessions hold tokens that also work without the proxy, such as sessions on a runner that registers directly. For these, the proxy checks each API connection and can then let it pass without decrypting it.

## What checks and redemption carry

- A single check can cover a session's API connections, and that check includes no headers.
- To redeem a token, the proxy can also send the request's path, unredacted and without its query string.
- At runner registration, these calls carry the secret the runner starts with to Anthropic to check it. That secret is the environment secret or, for an on-demand runner, the single-use secret that its `spawn-runner` hook receives.